**Context cost of hooks in Claude Code**

Hooks, which Claude Code runs at lifecycle events, execute outside the main conversation and load nothing by default. Their context cost is zero, with one exception: output that a hook returns and that gets added as messages to your conversation. This makes hooks ideal for side effects, such as linting and logging, that don't need to affect Claude's context.